**How do I let Claude call my own tool from a script instead of one call at a time?**

On the Claude API this is programmatic tool calling: Claude writes code that calls your tools inside a code execution container. You switch it on with two entries in the request. Include the `code_execution` tool (version `code_execution_20260120` or later) in `tools`, and add `allowed_callers` to every tool Claude should call from code. That field specifies which contexts can call a tool. In Python:

```python
tools = [
    {"type": "code_execution_20260120", "name": "code_execution"},
    {
        "name": "query_database",
        "description": "Execute a SQL query. Returns a list of rows as JSON objects.",
        "input_schema": {
            "type": "object",
            "properties": {"sql": {"type": "string"}},
            "required": ["sql"],
        },
        "allowed_callers": ["code_execution_20260120"],
    },
]
```

The model must support the feature. Claude Haiku 4.5 accepts this tool version but doesn't support programmatic tool calling.